`export ANTHROPIC_BASE_URL=https://cma.example.com` is the command that directs the `ant` CLI in one terminal to a self-hosted Claude Managed Agents server. A developer runs it after `cma-server-admin login`, and the value is the same URL that `login` used. Each developer keeps one terminal for the server, and any new terminal needs the export again. Claude Code and `docker compose` read `ANTHROPIC_BASE_URL` too, so neither may be run in a terminal where it points at the server.